The Google managed and Anthropic managed offerings of Claude Models on Google Cloud both carry the deprecated Claude Opus 4.5, under IDs that differ by one character:

```
claude-opus-4-5@20251101   (Google managed)
claude-opus-4-5-20251101   (Anthropic managed)
```

An at sign sets off the date in the Google managed ID, and a hyphen does so in the Anthropic managed ID. The hyphenated form is identical to the model's Claude API ID.